**Q: I'm new to the Anthropic Terraform provider. How do I choose which identity a Managed Agents agent runs as?**

Use the optional `execution_identity` attribute of the `anthropic_beta_agent` resource, which sets the execution principal for that agent's runs. It offers two optional nested blocks, `aws_role` and `service_account`. The `aws_role` block can carry an IAM role's ARN, while `service_account` has no attributes of its own, so it is written empty:

```terraform
execution_identity = { service_account = {} }
```

Leaving `execution_identity` out, sending null, or sending `{"type": "service_account"}` stores the default. The provider is in public beta, and Anthropic warns that breaking changes may require configuration updates.